# How to limit the work PR Steward takes on

PR Steward is an agent that addresses review feedback, failing checks, and merge conflicts on the GitHub pull requests that you open. These steps narrow its work on all of those pull requests. A connected GitHub account is required to change the option in step 2.

1. On claude.ai, go to **PR Steward** in **Settings > Code**, at https://claude.ai/settings/claude-code#pr-steward.
2. For **How much should Steward do on its own?**, select **Customize**. The other choices are **Off**, **Only when tagged**, and **Act on its own**. With **Customize**, each repository's own setting decides when PR Steward starts.
3. Switch off whatever you'd rather handle yourself. Every toggle begins in the on position:
   * **Failing CI and merge conflicts**
   * **Findings from Code Review and other review bots**
   * **Reviewer comments**, with **Reply and resolve threads** beneath it. The second works only while **Reviewer comments** is on.
   * **Include your draft PRs**
4. If you kept **Failing CI and merge conflicts** on, set **Update your branch from the base**. It determines when PR Steward merges the base branch into yours, and the values are **When it falls behind**, **Only on conflicts**, and **Never**.
5. Decide about drafts. Leaving **Include your draft PRs** on lets PR Steward work on your drafts where an Owner set the repository to include drafts, and also where an Owner set the repository to **Manual** and someone asks for PR Steward on the draft. Switch it off and PR Steward starts on your drafts in neither case.

A repository can give its own instructions in `.claude/skills/steward/SKILL.md`, and that file can say something different from your toggles. Where the two disagree about what PR Steward does after it starts, the repository's file applies.